Someone who wants a new design or slide deck in Claude Desktop with a third-party provider can go to the Artifacts page, or can enter a slash command; Claude may also choose a design or a deck without being told which. In the Design and Slides beta from November 19, 2026, the two commands are `/design` and `/slides`.